Support staff at a bike-rental company occasionally ask an engineer what the maintenance-scheduling agent did in a given run. The engineer wants a tiny command-line dump with one line per event, and has no use for a connection that stays open.

Polling fits this. A Claude Managed Agents session records its activity as events, and the Java SDK lists them through the `client.beta()` namespace:

```java
for (var event : client.beta().sessions().events().list(session.id()).autoPager()) {
    System.out.println(event.type() + ": " + event);
}
```

Each line starts with `event.type()`, followed by a colon and the event itself, so the engineer can scan the left edge for the kind of event that matters. `list(session.id()).autoPager()` covers past events. Watching events arrive live is the job of a different call, `streamStreaming(session.id())`.